**Which Python function merges a new preview event into the draft so far?**

A live preview in Claude Managed Agents (beta) arrives as an `event_start` announcement and a run of `event_delta` fragments, and something has to merge each arrival into the current draft. The Python SDK does this with `accumulate_managed_agents_event`, which receives the earlier snapshot and then the new event, and yields an `agent.message` snapshot. Application code keeps those drafts under their event IDs. Any draft is display-only until the buffered `agent.message` replaces it.

```python
previews: dict[str, BetaManagedAgentsAgentMessageEvent] = {}

# on an event_start there is no earlier snapshot yet
snapshot = accumulate_managed_agents_event(None, event)
```